A webinar team's desktop app logs an attendee twice whenever their connection drops and returns, and people held before admission seem to vanish from the app's view. Luis, who maintains the Electron code, needs to know what to review.

The event and state handling check in the Zoom plugin's Meeting SDK Electron preflight runbook (Anthropic's knowledge-work-plugins repository) has three points. Meeting and session state changes should be correlated with participant identity and role. Reconnect and waiting-room transitions should be handled explicitly. Callback, promise and event handlers should be idempotent, meaning that running one again has no additional effect; the runbook's stated reason is to avoid duplicate actions.

Luis applies each point to his Zoom Meeting SDK code. He ties state changes to who the participant is and what role they hold, writes explicit paths for reconnects and the waiting room, and makes his logging handler safe to repeat.